# Troubleshooting: "I can't choose Always allow" for a Microsoft 365 tool in Claude

**Symptom.** Claude asks for confirmation each time it sends an email, posts a Teams message, changes a calendar event, or sets an automatic reply through the Microsoft 365 connector, and you want it to stop asking. Always allow is the permission that lets Claude use a tool without a prompt.

**On Free, Pro, Max, or Ultra.** Asking is the default outside "Automatically approve" mode. You can choose Always allow yourself for any of these tools, and Claude then uses that tool without checking with you.

**On Team or Enterprise.** Eleven Outlook, Calendar, and Teams tools carry a limit, including `outlook_send_mail`, `outlook_create_event`, and `teams_send_chat_message`. Always allow is unavailable to you for such a tool unless an admin set it to Always allow on or after November 9, 2026. Without that, you confirm each use until the limit is removed on or after December 9, 2026.

**Your organization added the connector for the first time after November 9, 2026.** The limit doesn't cover it. Your admin picks Always allow, Always ask, or Blocked per tool, and you can choose Always allow once the admin has set that tool to Always allow.

**An admin removed and re-added the connector, and the limit remains.** The organization usually keeps its original install date, so reinstalling usually doesn't affect the limit.

**You're working in Cowork.** Check with an admin whether the organization setting **Allow "Always allow" for connector tools** is on. Cowork users can choose Always allow for these tools only when it is.

**Your organization has enabled HIPAA.** These changes to default blocks and limits don't include it, and adding the connector for the first time doesn't end the limit.